**Our laptops run Claude Desktop on 3P on a network with no route to a git server, and there's no HTTPS file host they can reach either. Can I still push plugins with a marketplace?**

A marketplace is the wrong tool for those machines. A plugin marketplace (the `marketplace.json` catalog that lists your plugins) is hosted either in a git repository or over HTTPS, so each device has to reach one of the two. When devices running Claude Desktop on 3P can reach neither a git server nor an HTTPS file host, deploy the plugins from a directory instead. If the devices can reach either kind of host, a marketplace remains the recommended way to distribute your organization's plugins.